**A number, a category list and an optional reason: building a risk-scoring prompt**

Suppose a moderation service needs three things for each comment: how risky it is, which rules it breaks, and sometimes why. With the Claude API, all three can arrive in a single JSON object. The prompt has to supply the comment itself, the unsafe categories to check against, and directions for choosing a risk level. It then names the JSON fields to return: `risk_level`, `categories` and an optional `explanation`. Anthropic's Python moderation example wraps this pattern in a function called `assess_risk_level`, which is used like this:

```python
risk_level, violated_categories, explanation = assess_risk_level(
    comment, unsafe_categories
)
```